Loading MCP tool schemas only when they are needed is the job of MCP tool search in Claude Desktop on 3P, and its default state varies by provider. Microsoft Foundry, for instance, starts with the feature off. Among the providers used without a custom base URL, two that start with it on are Claude Models on Google Cloud (Anthropic managed) and Claude Platform on AWS.